`permissions.blockReadsOutsideWorkingDirectories` in Claude Code (v2.1.257 or later) is a Boolean. It is unset by default, in which case reads outside the working directories follow your permission mode. With `true`, Claude's file tools refuse those reads. A `true` in any settings file applies, while `false` is the same as unset. A repository can therefore turn the block on for itself but can't lift yours.

```json
{
  "permissions": {
    "blockReadsOutsideWorkingDirectories": true
  }
}
```